Nadia set up a Claude workspace for a new grants office last week and typed in the address of its incoming director so he could lead it. He now says that he never received an email and doesn't know how to get in.

Nothing was lost. When a tenant administrator adds an organization (a workspace with its own users, seats and settings) in Claude for Government, the **Primary Owner email (optional)** field creates an account for the organization's first Primary Owner, but no invitation is sent. Nadia needs to tell the director where to sign in. The field has two conditions: it is only for someone who has no account in the tenant yet, and the address must be on one of the tenant's verified domains. A newly hired director with an address on a verified agency domain fits both.